`xlsx` is the `skill_id` of Anthropic's Excel skill, which lets Claude produce workbooks containing formulas, formatting and charts. The Claude Cookbook notebook "Claude Skills for financial applications" (Python, Anthropic SDK 2.0.0 or later) uses it for a financial dashboard and a portfolio analysis workbook. Its skills-list entry has `type` set to `"anthropic"` and `version` set to `"latest"`, exactly as the PowerPoint skill's entry does, so `skill_id` is the only field that differs.

```python
[{"type": "anthropic", "skill_id": "xlsx", "version": "latest"}]
```